Telling API failures apart in Python became more fine-grained on 2026-11-04, when Anthropic's Python SDK (anthropic-sdk-python) received error classes matching HTTP statuses and API error codes. From that date a caught status error also carried an error code, details and an API message, exposed as `error_code`, `details` and `api_message` on `APIStatusError`. Types for error details and additional error type values came in the same release, version 2.5.0.